**Reopening a Claude Code conversation from a different folder**

Someone who started a Claude Code conversation in one folder and is now working in another doesn't have to change directories to get it back. The same holds for a conversation that `/cd` relocated. What is needed is the session ID, passed as `claude --resume <session-id>`. The lookup gives priority to what is nearby: the directory of the current project, along with its git worktrees. All the other projects stored on the machine come second in the search order.